**Q: Raw HTTP to Claude in Microsoft Foundry with an API key. Is the header `api-key` or `x-api-key`? Also, it's a small side project, so can the key live in my repo?**

Either header works. For API key authentication, Foundry takes the key in `api-key` or in `x-api-key`, so pick one. If you use an Anthropic SDK instead of direct HTTP, give the key to the SDK's Foundry client.

Keep the key out of the repo. Anyone holding it can make requests to Claude through your Foundry resource, the container that carries your billing configuration. Never commit it to version control or share it publicly. With an SDK, you can set the `ANTHROPIC_FOUNDRY_API_KEY` environment variable, which the Foundry client reads automatically when it is defined.